**Waiting long enough for a paused response**

A Claude API turn can pause when it reaches the server timeout and return a token for continuing. The client has to be waiting still when that response arrives. If a client caps the duration of an entire request, the cap should therefore be set to the server timeout or higher. This check on the client timeout is part of preparing for Resumable Messages (beta), and letting the SDK resume on the application's behalf doesn't remove it.